**Looking for a way to refresh a secret**

The tool that invites seasonal staff to Claude at a ski resort needs a different secret this winter. Its developer stares at the existing key's entry, unsure what to do first.

Replacing an Admin API key, the credential a program uses to manage an organization, starts with creating a new key. The creation steps depend on the organization: a Claude Console organization creates a Console Admin API key, and a Claude Enterprise organization creates an Enterprise Admin API key.

The resort uses Claude Enterprise. Someone with the primary owner role, which can select any scope, opens **API** under **Organization settings** in claude.ai, clicks **Create key**, names the key, selects every scope the tool needs, and clicks **Create**. Scopes can't be added later, and the `sk-ant-api01-` secret is shown only once. Switching the tool over and deleting the old key come afterward.